`--max-items N` and `--limit` are two flags for list endpoints in the Anthropic CLI (`ant`), and they do different jobs. List endpoints auto-paginate, meaning `ant` fetches further pages from the Claude API on its own. `--max-items N` caps the total number of results at N. `--limit` only sets the server page size, so it puts no ceiling on how many results come back overall.